The `routes` key pairs a route name with an upstream URL in the proxy configuration of a Claude Platform MCP tunnel (research preview). Its value has to be a YAML map, in which each entry is a name followed by an address:

```yaml
routes: { name: http://host:port }
```

Given a YAML list in that position, the proxy exits with the error `cannot unmarshal !!seq into map[string]string`.